**How many tools to keep loaded from the start**

Three to five is the suggested count: the handful of tools that get used most often should be in Claude's context from the beginning. If `get_weather` is among an application's most-called tools, having it loaded up front means Claude 4.5 or a later model can call it without first running a search through the Claude API's tool search tool. No special setting is required for this. Immediate loading is what happens to any definition in `tools` that omits `defer_loading`.